**Q: Repository skill discovery with a self-hosted sandbox in Claude Managed Agents: supported?**

It isn't. Repository skill discovery is a cloud environment feature of Claude Managed Agents (beta), so it is available when Anthropic runs the sandbox, the isolated workspace where the agent runs commands and works on files. Once you run that sandbox on your own infrastructure as a self-hosted sandbox, the feature is gone.

Don't read this as losing skills altogether. Your skills are among the things that carry over when you switch from a cloud environment to a self-hosted sandbox. The part you give up is repository skill discovery specifically. A workflow that depends on it needs its sessions to run in a cloud environment.